**We clear old tool results and thinking out of long conversations using `context_management`. How does that sit with ZDR and HIPAA?**

That feature is context editing, and on the Claude API it qualifies for one arrangement but not the other. Context editing, sent to `/v1/messages` with `context_management`, includes tool use clearing and thinking clearing. The edits are applied in real time, and the feature is eligible for zero data retention (ZDR) under both Legacy ZDR and the beta Enterprise Frontier Safeguards (EFS ZDR) arrangement. It is not HIPAA eligible, so protected health information (PHI) must not go through requests that use it, even when those requests succeed.